# Decision guide: which call handles a session's files in Claude Managed Agents?

Claude Managed Agents (beta) exposes a session's files through two APIs. The session resources API manages what is mounted in the sandbox. The Files API lists and downloads files scoped to the session. The snippets use the Python SDK, with `session` as an existing session.

**You want to see what is attached to the session.** Use `GET /v1/sessions/{session_id}/resources`, or `ant beta:sessions:resources list` in the CLI. Every entry in `data` reports an `id` and a `type`.

```python
listed = client.beta.sessions.resources.list(session.id)
for entry in listed.data:
    print(entry.id, entry.type)
```

**You want to take a mounted file away.** Use `DELETE /v1/sessions/{session_id}/resources/{resource_id}`, or `ant beta:sessions:resources delete`. Supply the resource ID that came back when the file was added or listed. Below, `resource` is such a returned object.

```python
client.beta.sessions.resources.delete(resource.id, session_id=session.id)
```

**You want a local copy of a session file.** List with `GET /v1/files` (CLI: `ant beta:files list`), filter by `scope_id`, and include the beta header that the filter requires. Then download by file ID.

```python
files = client.beta.files.list(
    scope_id="sesn_abc123",
    betas=["managed-agents-2026-04-01"],
)
content = client.files.download(files.data[0].id)
content.write_to_file("output.txt")
```

**You want to know what persists.** Sessions hold state, and their transcripts remain until you delete them. Zero data retention (ZDR) is not available for Claude Managed Agents, apart from self-hosted Managed Agents under Legacy ZDR.